# Design note: what an MCP transport must carry after SEP-2260

**Audience.** Engineers designing a transport for the Model Context Protocol (MCP). A transport moves JSON-RPC messages between client and server. This note is based on SEP-2260 (created 2026-02-16, Final), a historical record that the current MCP specification supersedes where they differ.

**Starting point.** In the 2025-11-25 specification, a server answering a Streamable HTTP POST request MAY send JSON-RPC requests and notifications ahead of its response, and those messages SHOULD relate to the originating client request. Because the wording was only SHOULD, the normative text did not enforce the link.

**Scope that can be dropped.** SEP-2260 declares standalone `roots/list`, `sampling/createMessage` and `elicitation/create` requests, sent on independent streams with no related client request, unsupported. They MUST NOT be implemented, and future transports are not required to handle them.

**Resulting simplification.** Arbitrary server-initiated request/response flows require a persistent connection from server to client. Once server requests are tied to client requests, a transport needs only request-scoped bidirectional communication, in which the server's requests and the client's answers travel within the scope of one client request.

**Correlation.** Each of the three request types logically MUST be associated with a valid client-to-server JSON-RPC Request Id. At the time of the proposal the MCP Data Layer did not enforce that association.

**Remaining exception.** The `ping` request is exempt from the association rule. As a keep-alive and health-check mechanism, it lets a Streamable HTTP server hold a Server-Sent Events (SSE) stream open for a long time while it has no notifications or requests to send. SEP-2260 says future transport implementations will remove the need for such dissociated pings.